**Using a plugin from a chat conversation with Claude**

Someone who wants to install a plugin and work with it while chatting with Claude has two surfaces to choose from. One is chat on the web; the other is the Chat tab inside Claude Desktop. Both show plugins, and chat supports installing them as well as using them. Anthropic's changelog calls this capability plugins in chat.